**What a Claude data export contains**

A Claude data export includes conversation data, the user data for the account, any voice recordings the user has shared with Anthropic, and saved monthly recaps, although some exceptions apply to the recaps. Two things are left out. The original files the user uploaded are not part of the export, and the saved Personal Finance dashboard is not included yet.